Priya, a product analyst, is getting a replacement MacBook on Monday and assumes her chats and projects will appear once she signs in. Her company runs Claude Desktop on third-party (3P), which keeps a user's conversations and settings on the device itself, so they have to be moved.

There are two ways. In an export and import, an administrator turns on two settings, and Priya exports her data to a zip file on the old Mac and imports it on the new one. In a copy, an administrator copies her folders across. A copy moves more data. Both ways need the same platform (macOS, Windows or Linux) on both devices, so Mac to Mac works.

Priya should ask her administrator which way the organization uses. Her data stays on the old MacBook until someone removes it, so she keeps that laptop until the move is finished.